# Troubleshooting: my workflow run never uses my specialist agents

**Applies to:** Claude Managed Agents (beta), `multiagent_20261001` type, TypeScript SDK. This type isn't accepted on Amazon Bedrock.

**What you see.** You created specialist agents and put them on the roster, `subagents.predefined_agents`. The main agent starts a workflow run (the server's background execution of a multi-phase program the agent wrote), but the run's threads belong to agents you never created.

**Why.** A workflow doesn't use the roster. It can call agents listed in `workflows.predefined_agents`, and it can define its own because `workflows.inline_agents` defaults to `{"type": "enabled"}`. With nothing listed under `workflows`, self-defined agents are all it has.

**Fix.** List the specialists under `workflows`. That list accepts up to 20 entries in the same forms the roster uses, so `specialists` below can be the array you already built.

```typescript
const agent = await client.beta.agents.create({
  name: "Contract Reviewer",
  model: "claude-opus-5-6",
  system: "You review contracts. For more than a few contracts, start a workflow run. Review one or two yourself.",
  tools: [{
    type: "agent_toolset_20260401",
    default_config: { permission_policy: { type: "auto" } },
    configs: [{ name: "web_fetch", enabled: false }, { name: "web_search", enabled: false }],
  }],
  multiagent: {
    type: "multiagent_20261001",
    workflows: {
      type: "enabled",
      predefined_agents: specialists,
      inline_agents: { type: "disabled" },
    },
  },
});
```

**About `inline_agents`.** Listing agents makes them available to the workflow, which may still define others. Setting `inline_agents` to `{ type: "disabled" }` removes that ability and confines runs to your list. In that case `specialists` must hold at least one agent, or the request fails with a 400.

**Do you still need the roster?** Only if the main agent should delegate directly to those specialists outside a run. Dynamic workflows operate whether or not a roster or an advisor is present.